Lower cost and faster responses from Claude are available to applications that send identical content again and again, for example a conversation whose opening message is included in every follow-up. Claude reads its earlier processing of that content from a cache, so the request finishes sooner and the reused portion is cheaper. These gains come from prompt caching, and they do not extend to content that differs from what was sent before.